What a company does after Anthropic decides on its application from a vendor's link depends on the wording in the Verification Portal. A company that can go on to set up the beta Enterprise Frontier Safeguards (EFS) program sees **Approved** beside **Finish setup**. When the EFS terms are closed to the company, the page pairs **You're approved** with **Set up organizations**. An approved company whose organization is unable to accept the terms gets **Setup isn't open for this organization yet**. A declined application or an ended approval shows as **Not eligible yet**.